**Legacy Zero Data Retention on Claude Models on Google Cloud**

Legacy Zero Data Retention (ZDR) changes how an organization on Claude Models on Google Cloud (Anthropic managed) adopts customer-owned storage in Enterprise Frontier Safeguards (beta). In the Claude Console, such an organization uses a new workspace. It selects the **Enterprise Frontier Safeguards** card and its Google Cloud Storage bucket while creating that workspace. A conversation with the Anthropic account team comes first, because Sealed Safety Data might go to Anthropic-managed storage at first.